**Worked example: an interactive session on Claude Code 2.1.284**

Priya, a developer, opens her project directory and runs `claude` to start Claude Code, Anthropic's agentic coding tool, at version 2.1.284.

1. **The session starts.** Priya has configured no permission mode, so the terminal session begins in auto mode. This release applied that starting mode to interactive terminal and VS Code sessions on every plan and provider. Had she set `permissions.defaultMode`, her setting would have won.

2. **She works with Sonnet.** On the Anthropic API, 2.1.284 made the newly added Claude Sonnet 5.5 (`claude-sonnet-5-5`) the default Sonnet model. It has 1M context and was listed at $2/$10 per Mtok (million tokens), with $0.20/Mtok cache reads for that model.

3. **Some MCP servers are not ready.** One failed to connect and another needs authentication. She types `/mcp reconnect all`, a command new in this version, and both are retried at once.

4. **Claude needs a file outside the working directories.** Auto mode prompts before the read. Priya picks "Yes, but ask again next time", so this read proceeds and later ones still prompt her.

Her colleague Tomas works through a Claude apps gateway that has a spend limit. His gateway runs 2.1.284 or later, so `/usage` and his status line show dollar amounts in the form "$271.40 / $500.00 spent this month". His status line's `rate_limits.spend_limit` carries the new fields `used_usd`, `limit_usd` and `period`.